**Briefing: Ramp's Incident Response Tooling Built on Claude Code**

**What was being built.** When Anthropic published its customer story on Ramp, the financial operations company was building specialized tools for incident management. The tools connect Claude Code, an AI coding assistant, to Ramp's observability stack, the monitoring systems such as Datadog and Sentry that on-call engineers consult during an incident.

**How the connection works.** Claude Code integrates with Model Context Protocol (MCP) servers. Through them, it autonomously aggregates logs, error reports and system metrics when an incident occurs, and engineers quickly receive consolidated, relevant information.

**Expected effect.** Early observations suggested that the integration could reduce initial incident triage time by up to 80%. The stated reason is that on-call engineers can quickly understand complex system issues without manually piecing together data from multiple sources.

**How firm the figure is.** Three qualifiers attach to the 80% number. It rests on early observations, it describes what the integration could achieve, and "up to" marks it as an upper bound. The story's headline list words the same result as up to 80% reduction in incident investigation time with new internal tooling, while the detailed description refers to initial triage.

**Context within Ramp.** Incident response was one of several uses of Claude Code at the company, and code writing was already happening at volume. Anthropic's story reports that Ramp implemented more than 1 million lines of AI-suggested code in 30 days with Claude Code.